Auto-connect is a connector feature available for Team and Enterprise plans on Claude. It lets a connector, the link between Claude and an outside service, be authorized once for the entire organization. Team members then inherit access automatically on first login. This differs from simply enabling a connector for the organization, where each person still has to authenticate individually before using it.